AfterShip Channels for TikTok Shop is a Claude marketplace plugin whose listing makes a productivity claim for sellers: "Get more done across your selling channels with less manual work and fewer tool switches." The statement is the listing's own description of the benefit, and it follows the listing's account of the plugin's commerce and affiliate features.